**I wrote a neat formatter that prints the open tabs as a table for `list_tabs`. Where in the result does its output go?**

Nowhere; you won't need it. For `list_tabs`, `new_tab`, `switch_tab`, and `close_tab`, the four tab management members of the Claude API's browser use tool (`browser_toolset_20260801`), a successful result's `content` is a single `browser_state` block, your structured tab inventory, with no text and no image beside it. The API composes the wording that Claude receives. Your own prose comes in only when one of these calls fails. Then the shape flips: put ordinary error text in `content`, set `is_error: true`, and omit the `browser_state` block.